**`.abort()` on a `MessageStream` (Anthropic TypeScript SDK)**

`.abort()` cancels a `MessageStream`, the object that `anthropic.messages.stream()` returns. It aborts the runner and the streaming request, and any in-flight network requests are aborted as well. Calling it is equivalent to calling `.controller.abort()` on the stream's underlying `AbortController`. It is one of two ways to cancel a stream; the other is to `break` from a `for await` loop.

```ts
import Anthropic from '@anthropic-ai/sdk';

const anthropic = new Anthropic();

const stream = anthropic.messages.stream({
  model: 'claude-sonnet-5-6',
  max_tokens: 1024,
  messages: [{ role: 'user', content: 'Write a long story.' }],
});

stream.abort(); // same effect as stream.controller.abort()
```